Phase 4, "Literature Integration," is a step of the Intuition Pumps workflow for generating research ideas in the scientific-problem-selection skill of Anthropic's Bio-Research plugin. The skill tells Claude to ask the user two things: which 2-3 key questions or gaps the idea addresses, and what should be searched in PubMed to understand the current state of the field, identify related approaches, and find empirical knowledge from adjacent domains. The aim is to ensure that the idea has appropriate scope and hasn't been thoroughly explored.